A chief information officer at a logistics firm has watched several teams try Claude on small projects and now has to decide what a company-wide deployment would demand. She wants something pitched at her level, where the question is how to operate Claude safely across a large organization.

Anthropic runs a webinar series for this audience called "Claude in Production: Executive Briefings." It consists of live briefings for technology and security leaders on what it takes to run Claude safely at enterprise scale. Anthropic describes the series as being for executives and for the leaders who work alongside them, so the CIO could attend herself and also bring in her head of security and the managers who report to her on the rollout.